**How to create a service account with curl (Claude API)**

A service account is a named, non-human identity that workload identity federation rules target. These steps create one in your own organization.

1. **Get the right credential.** The call needs an OAuth access token with the `org:admin` scope. Obtain one with `ant auth login --scope org:admin`, or use a token from a workload identity federation rule. Admin API keys are not accepted by this endpoint.

2. **Pick a name.** The `name` body parameter is the only required one. It is a slug of lowercase letters, digits and hyphens, between 1 and 255 characters long. `ci-deploy-bot` is valid, whereas `CI_Deploy_Bot` is not, because it has capitals and underscores. No two service accounts in an organization can share a name, and reusing one returns HTTP 409.

3. **Send the request** to `POST /v1/organizations/service_accounts`:

```bash
curl https://api.anthropic.com/v1/organizations/service_accounts \
    -H 'Content-Type: application/json' \
    -H 'anthropic-version: 2026-10-21' \
    -H "Authorization: Bearer $ANTHROPIC_API_KEY" \
    -d '{
          "name": "ci-deploy-bot"
        }'
```

The variable name in this command can mislead. Although it is called `ANTHROPIC_API_KEY`, the value sent after `Bearer` must be the `org:admin` OAuth access token from step 1 and not an Admin API key. The `anthropic-version` header is optional, so the call is also valid without that line.

4. **Check the result.** A successful call returns HTTP 200 with a `ServiceAccount` object describing the account that now exists in the caller's organization.